**Where do I put proxy and certificate variables so Claude Code background agents always get them?**

Use settings and not shell exports: either the `env` block of `~/.claude/settings.json` or your organization's managed settings. For example:

```json
{
  "env": {
    "HTTPS_PROXY": "https://proxy.example.com:8080",
    "NODE_EXTRA_CA_CERTS": "/path/to/ca-cert.pem",
    "CLAUDE_CODE_CLIENT_CERT": "/path/to/client-cert.pem",
    "CLAUDE_CODE_CLIENT_KEY": "/path/to/client-key.pem"
  }
}
```

Claude Code's background sessions are hosted by a shared supervisor process that takes its environment from the first shell to start it, so an export reaches them only by chance. Settings are the only configuration that gets to every background session on every machine, and proxy, CA, and mTLS (client certificate) variables can all be set there.